**Connecting a server to Claude Science with a sandbox**

For large or long-running jobs, Claude Science can run code on a server, lab machine, or cluster. If you want that code confined so it reaches only certain files and sites, choose the method that places it in a sandbox. Setup is one command on the target machine, and the link runs over HTTPS. This method, the recommended one of the two available, is called remote control.